**Who Supplied What: Intuit, Anthropic and AWS in TurboTax's Tax Explanations**

Three companies worked closely together to bring Claude into Intuit Assist for TurboTax, Intuit's AI financial assistant, with the aim of further boosting filer confidence. Anthropic's case study on Intuit describes a different contribution from each.

**Intuit supplied the tax expertise.** It applied years of domain expertise, a robust data set and its proprietary tax knowledge engine. That engine codifies more than 100,000 pages, including descriptions and interpretations of the tax code, as well as more than 15,000 federal and state tax forms for individual and business tax filers in the U.S.

**Anthropic supplied the model and researcher support.** Claude brought natural language capabilities, though the case study names no specific model version. Intuit also collaborated extensively with Anthropic's team to further optimize Claude's performance for TurboTax. Nhung Ho, Intuit's Vice President of AI, said: "Anthropic provides exceptional support, giving us direct access to expert researchers who help us get the most out of Claude." Ho added: "Our close partnership has been instrumental in pushing output quality for our customers."

**Amazon Web Services supplied the route of integration.** Claude was integrated into the assistant via Amazon Bedrock.

The first two contributions meet in the explanations that customers read. According to the case study, pairing Claude's language capabilities with the tax knowledge engine lets Intuit give consumers more comprehensive, precise and helpful generative AI-powered explanations throughout the tax filing experience.